Intake & Assessment is Subskill 1, the first of two stages in the Prior Authorization Review Skill from the anthropics/healthcare GitHub repository. The skill, which automates a health insurance payer's review of prior authorization requests, lists this stage as taking 3-4 minutes. Its consolidated output goes to a waypoint file, a saved result that the second stage later loads:

```
waypoints/assessment.json
```